Tomás, a computer science student, got his class project to join a session with the Zoom Video SDK for Windows, but the panel where video belongs stays empty.

The troubleshooting table in the video-sdk/windows skill of the Zoom plugin for Claude (partner-built, in anthropics/knowledge-work-plugins) gives one cause for "Video not showing": the app is not calling `startVideo()`. The listed solution is to call `videoHelper->startVideo()` in `onSessionJoin`, a callback in a class that implements `IZoomVideoSDKDelegate`. The skill's example gets the video helper from the SDK object and starts video there:

```cpp
void onSessionJoin() override {
    // Start your own video
    IZoomVideoSDKVideoHelper* videoHelper = sdk->getVideoHelper();
    videoHelper->startVideo();
}
```

In the skill's full example, the same callback then fetches the local user with `sdk->getSessionInfo()->getMyself()` and subscribes to that user's video so that it appears in the window.